**Q: I'm using the Zoom plugin for Claude and need to pull SDK logs for a bug. Where are the instructions I should trust?**

Follow Zoom's official log retrieval guides. The Zoom plugin (`partner-built/zoom-plugin` in Anthropic's knowledge-work-plugins GitHub repository) has an "SDK Logs & Troubleshooting" reference in its general skill, and it says to always refer to these guides for the most up-to-date instructions:

- Video SDK: https://developers.zoom.us/blog/vsdk-log-retrieval-instructions/
- Meeting SDK: https://developers.zoom.us/blog/msdk-log-retrieval-instructions/

If those URLs are unavailable, the reference says to search for "zoom sdk log retrieval" to find the current documentation. The reference itself covers collecting Zoom SDK logs, which serve two purposes: diagnosing issues during development and supporting escalations to Zoom support.